**Testing an external key with gcloud credentials**

On Google Cloud (Anthropic managed), an external key config is tested against the customer's KMS (key management service) without an Anthropic API key. The token comes from `gcloud auth application-default print-access-token`, while `$ANTHROPIC_GOOGLE_CLOUD_PROJECT` supplies the project and `$EXTERNAL_KEY_ID` the External Key's ID:

```bash
curl https://claude.googleapis.com/v1/projects/$ANTHROPIC_GOOGLE_CLOUD_PROJECT/locations/global/claudeOrganization/invoke/v1/organizations/external_keys/$EXTERNAL_KEY_ID/validate \
    -X POST \
    -H 'Content-Length: 0' \
    -H 'anthropic-version: 2026-10-21' \
    -H "Authorization: Bearer $(gcloud auth application-default print-access-token)"
```

This bodiless POST is the Google Cloud form of the Claude API's Validate External Key endpoint.